**The funnel-in sentence for advisor prompts**

A funnel-in sentence is a line that developers add to the executor's system prompt when an agent has both Claude's beta advisor tool (`advisor_20260301`) and planner-like tools, such as a todo list tool. It directs the executor model to call the advisor before those tools, so the advisor model's plan flows into them. Anthropic's suggested system prompt reinforces calling the advisor early, but the sentence pointing at an agent's specific planner tools is written by the developer.